**Replacing a key pasted into the prompt**

A beekeeping co-op's harvest-logging agent writes to Notion, and its key currently sits in the agent's instructions. The developer wants it hidden and sent only in headers.

Claude Managed Agents (beta) handles this with an `environment_variable` credential in a vault. The sandbox gets a placeholder, and the secret is substituted at egress. With the Python SDK and an existing `vault`:

```python
env_credential = client.beta.vaults.credentials.create(
    vault_id=vault.id,
    display_name="Notion key for harvest log",
    auth={
        "type": "environment_variable",
        "secret_name": "NOTION_API_KEY",
        "secret_value": "ntn_your-secret-here",
        "networking": {
            "type": "limited",
            "allowed_hosts": ["api.notion.com"],
        },
        "injection_location": {"header": True},
    },
)
if env_credential.auth.type == "environment_variable":
    location = env_credential.auth.injection_location
    print(location.header, location.body)  # True False
```

Only `header` was sent, yet the response always carries both resolved fields; the omitted `body` became `False`. The environment must also allow `api.notion.com`, and self-hosted sandboxes don't yet support this credential type.